**How many evals does a Claude app need?**

Count the flows, and the answer is the same number. A developer whose Claude application has six of them ends up with six evals rather than a combined suite spanning everything. They need not all be built together: only the flow currently in question gets an eval, and the effort ends there. The short form of this scoping rule is "one flow, one eval."